With Claude Code's theme picker dialog open, Ctrl+E lets you edit the highlighted custom theme, and Ctrl+T turns syntax highlighting on or off. These are default keys, so you can reassign them in your keybindings configuration file. The editing shortcut runs the action `theme:editCustom`, the highlighting shortcut runs `theme:toggleSyntaxHighlighting`, and the pair make up the full action list of the context called `ThemePicker`.